A subtitle-translation service starts its agents with no spending limit and plans to add one later, only for customers on the free tier whose jobs run long. The first attempt to do so returns a 400 error.

Claude Managed Agents (beta) does not allow that order of events. A session budget, the hard ceiling on what a session spends at public list rates, can only be attached when the session is created. Adding one to an existing session that has none is rejected with a 400 error.

A session that was created with a budget is more flexible: its cap can be changed or removed at any time through a session update. The service can therefore pass `budget` at creation for every job, then adjust or remove the cap once it knows more. A changed `max_list_cost` must be strictly greater than the list cost the session has already consumed.